**Whose machine runs the code when Claude uses the code execution tool? Mine?**

Anthropic's. Code execution is a server-side tool on the Claude API, and server-side tools run on Anthropic's infrastructure. Claude's code runs in a secure, sandboxed container there, and nothing executes client-side. Your part is to include the tool definition in the request, and Claude handles the rest:

```json
{
  "type": "code_execution_20260120",
  "name": "code_execution"
}
```

Compare that with a user-defined tool such as `search_database`. For that kind, your application reads a `tool_use` block, executes the tool with the provided input, and sends a `tool_result` back. Code execution removes the client-side execution step.